Pricing, a reference page of Claude Platform at https://platform.claude.com/docs/en/about-claude/pricing, gives the full price list for Claude, with batch discounts and prompt caching rates included. For Claude Opus 5, a legacy model, those rates include a 50% discount on input and output through the Batch API. Its prompt cache writes cost $6.25 per million tokens for the 5m cache and $10 per million tokens for the 1h cache. Cache read prices vary from model to model, so the figure for one Claude model should not be assumed for another.